**What type does creating a bundle target return?**

*Experienced Go dev, first time with Claude Tag bundles in the Anthropic Go SDK. By analogy with domains I expected a plain target struct from the create call. What is the real signature?*

Creating a target returns a union type, `*anthropic.BetaClaudeTagBundleTargetUnion`, with the `Union` suffix in its name. The beta method is `client.Beta.Organization.ClaudeTag.Bundles.Targets.New`. It accepts the context, the `bundleID` string and params of type `anthropic.BetaOrganizationClaudeTagBundleTargetNewParams`, and it sends POST `/v1/organizations/claude_tag/bundles/{bundle_id}/targets`.

```go
var target *anthropic.BetaClaudeTagBundleTargetUnion

// params is an anthropic.BetaOrganizationClaudeTagBundleTargetNewParams
target, err = client.Beta.Organization.ClaudeTag.Bundles.Targets.New(ctx, bundleID, params)
```

By comparison, `Domains.New` on the same bundle returns `*anthropic.BetaClaudeTagBundleDomain`, whose name has no such suffix.